A TypeScript app that collects its hooks in a Set, or produces them from a generator, was affected by a breaking change in version 0.3.327 of the Claude Agent SDK. Those values started to be refused, along with a plain object, the value `true` and a number. Only an array was accepted afterwards. The rule holds at both levels of the hook options: the value under each hook event has to be an array, and so does the `hooks` field inside each matcher.